Several agents in one workspace can share an inference geography without each being configured for it. In Claude Managed Agents, the workspace's default inference geo, meaning the default location where model inference runs, is followed on each request by every agent that does not name a geography of its own. What takes an agent off that default is a pin, an `inference_geo` value in its model configuration. With no such pin, the workspace default applies.